A protocol writer who needs to list every procedure and evaluation that helps determine efficacy, in line with the trial's primary and secondary objectives, puts that material in Section 8.1, Efficacy Assessments. It sits under Section 8, Study Assessments and Procedures, a heading that stays empty itself because all text goes in the subheadings beneath it. This layout belongs to `FDA-Clinical-Protocol-Template.md`, the template asset of the clinical-trial-protocol skill in the anthropics/healthcare GitHub repository.